A startup making a sailing-log assistant reads the model name for its memory cleanup job from a configuration file that anyone on the team can edit. The developer wants a startup check that catches an unsupported name early.

The job is a dream, a research preview feature of the Managed Agents API on the Claude API. It reorganizes a memory store using past session transcripts and runs only on select models: Claude Fable 5.2, 5.1 and 5; Claude Opus 5.6, 5.5, 5, 4.8 and 4.7; Claude Sonnet 5.6, 5.5, 5 and 4.6; and Claude Haiku 5.5. In Python, the check can compare against their IDs:

```python
DREAM_MODELS = {
    "claude-fable-5-2", "claude-fable-5-1", "claude-fable-5",
    "claude-opus-5-6", "claude-opus-5-5", "claude-opus-5",
    "claude-opus-4-8", "claude-opus-4-7",
    "claude-sonnet-5-6", "claude-sonnet-5-5", "claude-sonnet-5",
    "claude-sonnet-4-6",
    "claude-haiku-5-5",
}
```